**Porting header-based attribution to Amazon Bedrock**

Code that identifies end customers through an HTTP header stops attributing requests once it targets Claude on Amazon Bedrock. The header in question, `anthropic-user-profile-id`, carries a user profile ID, and Bedrock never looks at it. Since an error is not a dependable signal here, inspect what the code sends. Attribution on Bedrock requires the ID in the body, in a top-level field called `user_profile_id`, for example `"user_profile_id": "uprof_011CZkZCu8hGbp5mYRQgUmz9"`. Calls through `Converse` put that field inside `additionalModelRequestFields` instead.